Your Anthropic account team is the contact for requesting self-hosted Claude Managed Agents, the deployment in which the Managed Agents server is your own and not the hosted service. An organization that doesn't have access asks that team for it. If you belong to a Claude Console organization that already has access, sign in at https://platform.claude.com and switch to that organization.